**An empty repository list or a missing plugin event**

Two oddities in a Claude Tag Bundle's Activity Feed history can share a cause. One is an event that lists no repository changes. The other is a plugin edit for which no event can be found. Both can follow a request to the beta Claude Tag API (Claude Enterprise only) that returned `503`. Neither proves what was or wasn't saved; the Bundle's repository lists and plugin list show the stored state.